Sending both `Authorization` and `authorization` for one Claude API telemetry destination is not allowed, because two header names can't differ in case alone. Other limits apply too: 20 headers in total, 128 characters per name, 4,096 printable ASCII characters per value with no leading or trailing space, and 16,384 bytes for names and values taken together. These constraints cover the `headers` parameter of `POST /v1/organizations/telemetry_destinations`, which registers an OpenTelemetry destination.